**Two TypeScript services, different npm installs for tracing**

Service A already uses the OpenTelemetry SDK; service B has never used it. Both call Claude and want spans. B needs four OpenTelemetry packages so it can print spans, while A skips them:

```bash
npm install @opentelemetry/api @opentelemetry/sdk-trace @opentelemetry/context-async-hooks @opentelemetry/core
```

What the two share is the step that brings in the current Anthropic TypeScript SDK, the component that emits those spans:

```bash
npm install @anthropic-ai/sdk@latest
```